**The four-step recovery for `schema_enforcement_failed`**

`schema_enforcement_failed` (Claude API structured outputs, models later than Claude 5.5) marks output that missed its schema. Recover in this order:

1. Discard the response, run none of its tool calls, and keep it out of the conversation history.
2. Resend the request from your own code. Server tools might have run already and can run again.
3. After a second failure, check that the prompt and the schema ask for the same keys and values.
4. If they agree, log the request or send it to a person instead of dropping it.